A team lead reads his agent's closing message, which says that all tests pass. He is about to merge the fix but cannot tell whether the agent changed anything after its last test run.

The Claude Cookbook tutorial for Claude Managed Agents, published on April 8, 2026, recommends not taking the agent's word for it. A follow-up `user.message` event to the same session has the agent re-run every assertion and print the final file. This catches over-fixing or a regression introduced between the last in-loop run and the end of the turn. In the Anthropic Python SDK:

```python
from utilities import stream_until_end_turn

client.beta.sessions.events.send(
    session_id=session.id,
    events=[
        {
            "type": "user.message",
            "content": [
                {
                    "type": "text",
                    "text": "Re-run every assertion from /mnt/session/uploads/test_calc.py "
                    "against your final calc.py, then cat /mnt/session/outputs/calc.py.",
                }
            ],
        }
    ],
)
stream_until_end_turn(client, session.id)
```

`stream_until_end_turn` is the Cookbook's own helper in `utilities.py`. It prints the agent's text and tool names until the turn ends or the session terminates.